More than 500,000 curated trails and a community of over 90 million trail-goers are the two figures that one Claude marketplace listing gives for the outdoor platform behind its plugin. The community is named as the origin of the reviews, photos and ratings that accompany the trails. The platform is AllTrails, which the same listing calls the most popular and trusted outdoor exploration platform in the world.